No sessions are running anymore on the single Docker host where a veterinary supply wholesaler keeps its reorder agents. The administrator's instinct is to bring the whole stack down at once and start the upgrade.

For self-hosted Claude Managed Agents on Docker Compose, that would be too much, too soon. Idle sandboxes first need time to save their memory store files. The wait is 1 minute longer than `CMA_SANDBOX_MAX_IDLE` in the old `.env`, which comes to 2 minutes by default. Then, in the old Compose directory, stop only the sandbox service:

```bash
docker compose stop sandbox
```

A stack that uses the egress gateway adds `cma-egress` to the same command:

```bash
docker compose stop sandbox cma-egress
```

Everything else stays running, because the backup that comes next needs the stack's database.